**The isolved People Cloud Connector for Claude: What Employees Can Do**

The isolved People Cloud connector is listed in the Claude marketplace under the tagline "Your isolved data, inside Claude." For employees, it provides self-service access, meaning that a person works with their own isolved HR data from within Claude.

The listing describes employee features in three areas.

Time off is the first. An employee can check their time off balances and can also submit a time off request, so this area covers both looking information up and taking an action.

Pay is the second. The connector shows pay history with full earnings and deduction detail. It also presents withholding in plain language.

Direct deposit is the third. Employees can review their direct deposit splits, that is, how their pay is divided among accounts. The listing states that account numbers are always masked in this view.

Taken together, these features cover several questions an employee might bring to Claude about their own record. Someone planning a week away can check a balance and then submit a request. Someone studying a past paycheck can look through the earnings and deductions in their pay history and read the withholding in plain language. An employee who wants to confirm how a deposit is divided can see the split, with the account numbers masked. In each case the data involved is the employee's own HR data.